Historical figures like those on the Claude Console's Cost page (`platform.claude.com/spending/cost`) and Usage page (`platform.claude.com/spending/api-usage`) can also be retrieved in code. When an analyst needs similar data for the organization in granular form and delivered to a program, the legacy route for Claude Console organizations is the Usage and Cost API. Integrations being built now should use the beta Usage and Cost Analytics API.